**Spec: An Internal Admin Tool for Memory Stores**

*Goal.* A small command-line tool for managing memory stores in Claude Managed Agents. A memory store (public beta) is a workspace-scoped collection of text documents that agents keep across sessions.

*Language.* Either TypeScript or Go is acceptable. The create command would wrap `client.beta.memoryStores.create({...})` in TypeScript or `client.Beta.MemoryStores.New(ctx, ...)` in Go.

*Commands.* Besides create, the tool offers one command for each store operation: `retrieve`, `update`, `list`, `delete` and `archive`. The list command exposes three flags that map onto the API's filters: `include_archived`, `created_at_gte` and `created_at_lte`.

*Headers.* Store requests must carry `agent-memory-2026-07-22` as their only one of the two beta headers. The SDK sets it on memory store calls, so the tool adds nothing. In particular it must not inject `managed-agents-2026-04-01`, since a memory store request with both headers fails with a 400.

*Archive confirmation.* Because archiving is permanent, this command prints the following and waits for explicit confirmation:

- There is no way to unarchive the store.
- New sessions will be unable to attach it.
- The store itself can't be updated afterward.
- Its memories can't be created or updated.
- Sessions already attached stay attached, but their new memory writes will be rejected.

*Acceptance checks.* A store can be created and then found through list with a creation-time range. No store request from the tool includes the Managed Agents header. The archive command refuses to proceed without confirmation.